Volunteers on a bird-survey project have hundreds of field reports, and the coordinator wants summaries that point to the supporting sentences. Her developer already submits work in bulk, measures request size beforehand, reuses a long species guide across calls, and forces some replies into a fixed JSON shape. He needs to know which of these habits survive.

The passage pointers come from citations in the Claude API, supported by all active models, including `claude-opus-5-6`. Three of his habits carry over, because citations work with batch processing, token counting and prompt caching. The fourth does not. Structured outputs, which hold a reply to a strict JSON schema through `output_config.format`, cannot share a request with citations, and the API returns a 400 error for that combination. For cited summaries he removes the schema parameter. If he still needs fields, he prompts for one "field: value" line each and parses them in code.